Catching every refused turn in Claude Managed Agents takes two comparisons instead of one. A refusal, meaning a decline by a safety classifier, sometimes shows in only one place on the `session.status_idle` event, so code that reads a single field will miss some. The two places are `stop_reason.type` and `stop_details.type`, and a match on `refusal` in just one of them counts. In TypeScript, with `event` holding the parsed idle event:

```typescript
const refused =
  event.stop_reason?.type === "refusal" ||
  event.stop_details?.type === "refusal";
```

Optional chaining covers the `null` that `stop_details` holds on unrefused turns.